A portfolio register can still be built in the IP Counsel plugin (`ip-legal`) without a connected IP management system. With only a spreadsheet or export, Claude is directed to request the file and import whatever it contains; assets lacking a registration date or grant date are marked `unknown` for deadline computation. With no records at all, the approach is an interactive pass through each asset's type, jurisdiction, number, key dates and owner. Both paths belong to Mode 1 (Initialise) of the `/ip-legal:portfolio` skill in Anthropic's claude-for-legal repository.